`CLAUDE_CODE_ENABLE_FINE_GRAINED_TOOL_STREAMING=1` turns on fine-grained tool streaming in Claude Code for gateway and proxy setups. The feature streams tool inputs as Claude generates them, and it is off by default whenever an `ANTHROPIC_*BASE_URL` variable, such as `ANTHROPIC_BASE_URL`, points at a gateway or proxy. The value `1` takes effect there for new conversations.

```bash
export CLAUDE_CODE_ENABLE_FINE_GRAINED_TOOL_STREAMING=1
claude
```